**Code review: a Python helper that turns a Claude model's display name into an ID**

An admin screen lets staff type a model name, and this helper converts it for the Claude API:

```python
def to_model_id(name):
    return name.lower().replace(" ", "-").replace(".", "-")
```

**What it gets right.** A friendly name such as "Claude Opus 5.5" is not a model ID. The value to send is the lowercase, hyphenated alias, `claude-opus-5-5`, and the helper yields that string.

**Blocking: it constructs IDs.** Only exact listed IDs should be sent, since guessed or constructed ones cause API errors. Suppose someone types "Claude Haiku 5". Four families have a plain version 5 model: `claude-fable-5`, `claude-mythos-5` (verified organizations only), `claude-opus-5` and `claude-sonnet-5`, each Active with 1M context and 128K max output. Haiku is absent from that list. The current catalog has no plain version 5 Haiku, and its 5-series Haiku is `claude-haiku-5-5`. The helper would emit an unlisted string without complaint.

**Requested change.** Use an explicit table that fails on unknown names:

```python
MODEL_IDS = {
    "Claude Opus 5.6": "claude-opus-5-6",
    "Claude Sonnet 5.6": "claude-sonnet-5-6",
    "Claude Haiku 5.5": "claude-haiku-5-5",
    "Claude Haiku 4.5": "claude-haiku-4-5",
}

def to_model_id(name):
    return MODEL_IDS[name]
```

**Notes on the entries.** Claude Opus 5.6 and Claude Sonnet 5.6 are both Active and have no separate full ID, so each alias above is the only ID to store. They share a 1M-token context window and a 128K-token max output.

Claude Haiku 4.5 is the single current model listed under two exact IDs: the alias `claude-haiku-4-5` and the dated full ID `claude-haiku-4-5-20251001`. The table holds the alias because that is the one to use. Every other current model is listed under its alias alone.